**Q: How do I see which skills other lawyers have built?**

Run the registry browser in the legal-builder-hub plugin, which is part of Anthropic's GitHub repository anthropics/claude-for-legal:

```
/legal-builder-hub:registry-browser
```

This command browses community legal skills so that you can see what other practitioners have built for your practice area. A registry is a collection of community skills that the plugin can look through. The same command has a second use: it is how you add registries beyond the default one. The plugin watches lpm-skills by default, and any further registry is added through `/legal-builder-hub:registry-browser`.